CREparser Lease Abstraction, a Claude marketplace connector that summarizes leases into abstracts, describes a checking step that comes ahead of display. According to its listing, "CREparser finds every quoted clause in the PDF and checks each figure and date before anything is shown." The PDF here is the lease that the user attached. This is the listing's own claim about the connector.